Claude Managed Agents (beta) is not eligible for zero data retention (ZDR). One exception exists: self-hosted Managed Agents under Legacy ZDR. A Managed Agents session is a stateful resource, and its transcript continues to exist until you delete it. These terms apply to multiagent sessions and their session threads as part of Managed Agents.